**If I never consented to location sharing, does Google get anything about me from Claude's maps?**

Team plan. I haven't agreed to share my location.

**Answer:** Yes, Google still receives your IP address. When Claude shows maps or weather content, which is powered by Google Maps, IP addresses go to Google so that it can return relevant results. Location data is treated differently: Google receives it only from users who have consented, so yours isn't sent. Google also gets a generic search request that Claude creates from your query in place of your prompt. All of this data is subject to Google's privacy policy. The same handling applies on Enterprise plans once an Owner or Primary Owner has enabled maps.